Chat, Claude Cowork, and Claude Design on the Free, Pro, and Max plans were the places where Anthropic changed the model list on Oct 29, 2026, and that included access from Claude Desktop and Claude Mobile. In each of them, the model selector, the menu that lists the Claude models a user can choose, stopped offering Claude Haiku 4.5.